An always-on defense and operational ROI (return on investment) are the two outcomes that one Claude Marketplace listing claims for a security product. The means it names is an autonomous fleet of AI agents under the product's orchestration. Complex security workflows get automated, the listing says, and exposure intelligence is turned into continuous action. The product making these claims is Tenable Hexa AI.